**Q: I already allowed the iOS simulator in Claude Code Desktop. Why was I asked again when Claude went to launch my app?**

A: Allowing a device and approving a launch are separate. After you allow a simulator, Claude's actions on it, such as tapping, typing, and taking screenshots, run without prompts. Launching the app still needs your approval as the session's permission mode requires, so that mode determines whether you see a prompt.

The iOS Simulator pane, where the simulated device appears beside your conversation, is in public beta on macOS. It's on Pro, Max, Ultra, Team, and Enterprise plans, but not in Enterprise organizations with a HIPAA configuration enabled or with a third-party provider.